**`ANTHROPIC_BETAS` in Claude Code**

`ANTHROPIC_BETAS` takes a comma-separated list of additional `anthropic-beta` header values for Claude Code to include in API requests. Claude Code already sends the beta headers that it needs, so the variable's purpose is opting into an Anthropic API beta before Claude Code adds native support. It works with a claude.ai subscription too, unlike the `--betas` flag, which requires API key authentication. The names below are placeholders.

```bash
export ANTHROPIC_BETAS="<beta-one>,<beta-two>"
```